**Two betas, one request, raw HTTP. Syntax?**

Put both names in the `anthropic-beta` HTTP header with a comma between them. On the Claude API, sending a beta's name in that header is what turns the beta feature on, and a comma-separated list turns on several in the same request. This line enables a version of the MCP connector (the feature that reaches remote Model Context Protocol servers from the Messages API) together with the beta for adding an MCP server mid-conversation:

```
anthropic-beta: mcp-client-2026-09-15,inline-tools-2026-09-15
```

For a single beta, send its name alone. One caution applies to the MCP connector: choose just one `mcp-client` name for the list, since `mcp-client-2026-11-21` combined with another `mcp-client` header returns a 400 error.